Zencoder's roadmap, at the time of Anthropic's case study on its use of the Claude Code SDK, focused on expanding autonomous capabilities and enterprise features. The AI coding agent company was working on enhanced CI/CD integration for 24/7 autonomous development, remote agents with security-first deployment, and multi-agent pipelines for complex workflows. The team also planned to build on its testing strengths to push quality assurance further.